**Q: Using the TypeScript Claude Agent SDK, I want to start in plan mode, review the plan, then switch to `bypassPermissions`. What do I have to set up?**

Set `allowDangerouslySkipPermissions: true` from the start, then call `setPermissionMode()` when you want to switch:

```typescript
const q = query({
  prompt: "Help me refactor this code",
  options: {
    permissionMode: "plan",
    allowDangerouslySkipPermissions: true
  }
});

// Later, when you want to switch
await q.setPermissionMode("bypassPermissions");
```

While the session is still in plan mode, most edits made with Claude's file tools outside protected paths keep reaching your `canUseTool` approval callback. After the switch, Claude has full system access, so do this only in controlled environments where you trust all possible operations.